**Undoing a deletion in the MCP Registry**

Unpublishing a Model Context Protocol (MCP) server from the MCP Registry (in preview) is reversible. Suppose a publisher ran this command and later resumes maintenance:

```bash
mcp-publisher status --status deleted --message "No longer maintained" \
  io.github.my-username/my-server 1.0.0
```

The registry hid the server from its default API listings and kept the record. To restore it, the publisher changes the status once more, from `deleted` back to `active`.